Extended thinking, the legacy `budget_tokens` setting of the Messages API, is available everywhere for exactly one model, Claude Haiku 4.5. The platforms are the Claude API, Amazon Bedrock, Amazon Bedrock (bedrock-runtime), Claude Platform on AWS, Claude Models on Google Cloud in its Anthropic managed and Google managed forms, and Microsoft Foundry hosted on Azure or on Anthropic. Claude Opus 4.5 falls short of that coverage, as it is not listed on Amazon Bedrock or on Foundry hosted on Azure.